Getting files into and out of connected apps through Claude became a generally available feature, meaning a user may ask Claude to send their own files to supported apps or to save files that come from those apps. Claude's changelog announced this release in an entry named "Transfer files with connectors". The word "supported" matters, since the announcement covers only the connected apps that support file transfers.